# How DXC Chose Claude for Assure, in Sequence

Anthropic's customer case study on DXC Technology, a provider of core insurance systems, traces the path from requirements to platform. It doesn't say which Claude model version DXC tested, and the findings are DXC's own.

**First, the bar.** DXC fixed five criteria before picking a model:

1. Governance by default, with every action traceable
2. Production over pilots
3. A focus on the core, since 25% of an insurer's cost sits in underwriting and 75% in claims
4. Returns measurable decision by decision
5. Speed to value

**Second, the tests.** Claude met the criteria in the evaluations and benchmarks DXC ran. Commercial claims files can run hundreds of pages, and Claude held context on them where other models "just lost the thread," according to Bill Pieroni, DXC's Global AI, Strategy & Growth Executive. First-pass correctness on complex logic was better and came without the retry loops other models needed. Instruction adherence held on DXC's ten-case demo, and a compliance officer could sign off on the explanations without a translator.

**Third, the verdict.** "Claude reasons in language a client can read, defend, and audit," Pieroni said. He credited Claude with doing a better job of flagging uncertainty and asking instead of guessing, behavior he said regulated work like insurance demands. On safety, he said Anthropic "engineers safety into the model versus bolting it on as some kind of afterthought."

**Fourth, the build.** By the time of the case study, DXC had been building on the Claude Platform for about a year to create Assure, its orchestration platform. Claude works in every layer of Assure, and its API-driven design lets clients connect with no custom setup.